**A scheduler aimed at founders, creators, and marketers**

Founders who are building an audience, creators who are trying to post consistently, and marketers who run brand accounts are the stated target users of one social media scheduler on Claude's marketplace. Its listing uses the phrase "purpose-built" for these three groups. The product, which works across X (Twitter), LinkedIn, Substack, Threads, Bluesky, and Mastodon, is Typefully.